The Server Card Working Group, a Model Context Protocol (MCP) community group, owns the Server Card format and its discovery mechanism. The MCP Registry Working Group does not own them; its part is coordinating on alignment with `server.json`, the registry's format for describing servers, to avoid schema divergence. According to the Registry Working Group's charter, the MCP Registry will expose Server Cards plus local package-related metadata for published entries.